**Q: What legal risk does the ip-legal takedown skill flag if I send a notice on the wrong material?**

It points to 17 U.S.C. §512(f). Before a DMCA notice is delivered, the takedown skill in the ip-legal plugin of anthropics/claude-for-legal shows a warning box it calls the loud gate, which says that §512(f) creates liability for knowing material misrepresentations. The gate also names three situations as the fact pattern §512(f) was written for: sending a takedown on material that is in fact licensed, material that is owned by someone else, or material whose use is fair use.